**Closing a side pane from the keyboard**

A paralegal with a wrist strain avoids the mouse. In her firm's third-party (3P) deployment of Claude Desktop, which runs on the firm's own provider setup, she opens files beside a Cowork task all day and reaches for the mouse each time to dismiss them.

The Escape key handles it. For 3P deployments, Claude Desktop v4.4212.0 (2026-10-29) added Escape to close a side pane of a chat or Cowork task, such as a file or connector pane. Focus must be in the pane, and it then returns to whatever opened the pane.

The number of presses matters while Claude is replying. Escape in a pane closes the pane, and a second Escape stops the reply. To clear the file pane and let Claude finish, she presses Escape once.